Whenever one file fails its hash check, Rafael's agent host downloads the MCP server's entire catalog of instruction packages again. The failure may mean only that the author updated one package, so the workaround is wasteful.

The MCP Skills Extension (SEP-2640, created 2026-04-23) offers a narrower refresh. A `skills/get` result describes one Agent Skill as a point-in-time snapshot, exactly as a `skills/list` entry does, so it can go stale. Calling `skills/get` again refreshes that skill's digests, the SHA-256 hashes of its files, without re-enumerating the catalog:

```json
{
  "jsonrpc": "2.0",
  "id": 5,
  "method": "skills/get",
  "params": { "uri": "skill://pdf-processing/SKILL.md" }
}
```

Rafael's host MUST NOT use the content that failed verification. It proceeds from the current `resources` set in the new entry, and a set that differs from the earlier one revokes any content-bound approval.